**`vN/change.patch` and clean reverts**

`vN/change.patch` holds the diff for one round of eval hill-climbing on a Claude-powered app (the `/claude-api hillclimb` loop), where `vN` is that round's directory. Each round edits the actual files in the user's codebase and saves the resulting diff under this name so that the change can be reverted cleanly. When the artifact being changed is brand new and has no prior version to compare with, the diff is taken against `/dev/null`.